# Decision guide: which channels should Claude Tag search?

Workspace search is how Claude Tag, the Claude app for Slack, finds messages beyond the conversation in front of it. Out of the box it covers public channels across the workspace, even those Claude was never added to. The **Channels Claude can search** setting controls that reach.

| Value | What workspace search covers |
| - | - |
| **All public channels** (default) | Public channels in the workspace, whether or not Claude has been added |
| **Only channels Claude is in** | Public channels Claude has been added to |

**Keep All public channels** unless you have a reason to narrow search. Most organizations can leave the default in place.

**Choose Only channels Claude is in** when you want search confined to the channels Claude has been added to. The cost is coverage: Claude can't find messages in your other public channels, so an answer can lack context that your team expects Claude to have.

**Two situations that neither value changes:**

- Private channels stay out of workspace search under both values.
- A channel that includes a Slack guest has no workspace search at all, whichever value applies there.

**Where to change it.** The setting is per scope. Go to **Claude's access > Channels**, open the **Slack** page or the page of a workspace or a channel, select the **Advanced** tab, and find the setting in the **Channels** group. Only an Owner of your Claude organization can change it.